**Having Claude operate a computer interface**

A developer who wants Claude to work with a computer interface, through mouse clicks and keyboard input, has no new request pattern to learn if they already know how to give Claude a weather API or a database function. The exchange is identical: Claude requests an action, and the developer's code carries it out. This capability is called computer use, and it is regular tool use with a tool that simulates computer interactions.